**Send refusals in cross-session messaging**

Cross-session messaging in Claude Code (v2.1.224+ on macOS and Linux, v2.1.234+ on native Windows) refuses to send a message that is too large, too frequent, or addressed to a target it won't deliver to. Examples:

- The message is over the size cap.
- A rapid burst to a session on this machine has reached what that session's inbox accepts.
- A session beyond this machine is listed as unable to receive cross-session messages.
- The reply target on this machine fails a safety check, such as being a symlinked target.